Every link in Claude's replies opens inside the app, and Tomás, a student working on a class project in Claude Desktop's Code tab, has started copying the addresses into his usual browser by hand.

That behavior comes from a choice he made earlier. The first time you click an external link in the Code tab chat, a dialog asks whether links open in the Browser pane (Desktop's built-in tabbed browser) or in your default browser. To change the answer, use **Open links in built-in browser** in the Browser pane's **⋯** menu. When the option isn't listed there, open **More settings** in that same menu.

For a single link, Tomás doesn't have to change anything: **Cmd**-click on macOS or **Ctrl**-click on Windows opens it directly in the default browser.